**Q: We ship a `managed-mcp.json` and an MCP allowlist to every laptop. That keeps unapproved claude.ai connectors out of the desktop app's Claude Code sessions too, right?**

No. In the Claude desktop app's local and SSH sessions, neither the allowlist nor `managed-mcp.json` filters claude.ai connectors. The desktop app delivers those connectors to Claude Code in-process, and those two controls don't screen them.

A denylist entry can work, under two conditions: it has to be in managed settings, and the machine needs Claude Desktop v19.9903.0 or later. With both in place, the entry can block a connector in those sessions. Your organization's `blocked` tool entries on claude.ai connectors also apply there.